An AUROC of 0.85 on external validation data is the figure Basecamp Research reports for predicting whether a protein-coding antigen will trigger an immune response. AUROC, the area under the receiver operating characteristic curve, measures how well a predictor separates positive from negative cases. The predicted probability comes from embeddings of EDEN, the company's biological foundation model, and serves to prioritise vaccine targets for research use only. In the EDEN by Basecamp Research connector for Claude, this capability is called EDEN-Immunogenicity.